Experimental features and new model capabilities can be reached before they join the standard API, and beta headers are the way to get that access. Claude Managed Agents permission policies belong to this group. A developer who wants to set `auto`, `always_ask` or `always_allow` on an agent's tools is using a beta feature on any model, and the header it requires is `managed-agents-2026-04-01`.